When a law student wants to tell a client "here's what you should do" or "here's what I think about your case," the message has become substantive advice. It calls for `/status client`, or for talking with the professor first, because it is no longer routine correspondence. That boundary is drawn by the client-letter skill, the template-based letter tool in the legal-clinic plugin of Anthropic's claude-for-legal repository, which names substantive advice among the things it does not do.